What kind of demand is it, who are the parties, what triggered it, what is its legal or contractual basis, what outcome is wanted, which deadlines apply, what outreach came before, and how will it be distributed? The kind is recorded as one of `payment | breach-cure | cease-desist | employment-separation | preservation | other`. These eight make up the core that is always asked by `/demand-intake`, a skill in Anthropic's claude-for-legal litigation-legal plugin.